**Q: Which Darwinbox MCP tools cover time off, remote work and shifts? Exact names, please.**

The Claude marketplace listing for Darwinbox's MCP server includes these leave, attendance and shift tools:

```
darwinbox_apply_leave_encashment
darwinbox_apply_optional_holiday
darwinbox_apply_short_leave
darwinbox_apply_work_from_home
darwinbox_apply_outduty
darwinbox_apply_shift_change
darwinbox_apply_shift_change_regularize
darwinbox_apply_shift_swap
darwinbox_apply_weeklyoff_change
darwinbox_apply_assign_shift_weeklyoff
```

All ten names begin with the prefix `darwinbox_apply_`. Whether a given tool is available to you depends on the modules and tool visibility configuration your organization has enabled for you. Darwinbox's write actions follow a review-then-submit flow, in which Claude shows the details and asks for confirmation before filing anything.